**Surely the longer people stay away, the more Claude's 1-hour cache pays off? Our email-style assistant often gets replies the next morning.**

That holds only up to an hour. A gap longer than that expires the 5-minute and the 1-hour prompt cache alike, so the next request has to write the whole prefix again. On the 1-hour setting that re-write is billed at 2x the input price, compared with 1.25x on the default.

To check your own traffic, take the pauses longer than 5 minutes and see how many also run past an hour. If it's about 60% or more, stay on the 5-minute default. This applies to any Claude model, and next-morning replies will usually push a workload into that case.